**Will my claude.ai compliance key pick up a sibling organization later?**

*I made a Compliance Access Key on the claude.ai API settings page for one organization. I assumed I could widen it to the others under our parent afterward.*

You can't widen it. A Compliance Access Key, the credential Claude Enterprise organizations use for the Compliance API, has its coverage fixed at creation. There are two kinds. A single-organization key accesses only that organization, and that is what the claude.ai API settings page produces. A parent-organization key accesses every organization under the parent organization. That second kind is created at admin.claude.com, following the process for keys under Centralized Management, and not through the claude.ai page. To reach the sibling organizations with one credential, create a new parent-organization key there.